**The Model Access page comes before the first Claude request**

The Model Access page, found under Bedrock in the AWS Console, is where you request access to Anthropic models for Amazon Bedrock. Make that request before sending calls to Claude on the `bedrock-runtime` endpoint. The Anthropic models on offer are not identical in every AWS region, and AWS's documentation on model availability by region has the latest information on which models are where.